**Text embedding**

A text embedding is a numerical representation of the meaning contained in some text. It converts words and sentences into a format that computers can work with mathematically. A sentence such as "I'm very happy today!" becomes a list of numbers like 0.279 and -0.05. Developers building a RAG (retrieval-augmented generation) pipeline with the Claude API meet text embeddings in semantic search, where they represent both the user's question and the document chunks.